`references/template.md` is the skeleton for oncall handoff reports in the `oncall-handoff` skill of Anthropic's claude-tag-oncall plugin, kept in the GitHub repository anthropics/claude-tag-plugins. It instructs Claude to copy the headings, follow the one-line guidance under each, and then delete that guidance along with any section that would be empty. The skeleton is only a default. Where the team's playbook, runbook, imported custom-instructions doc, oncall memory, or a person in the channel defines a different template, Claude is to use the team's version.